**Instructions that should apply to one task only**

A team's release checklist matters at release time, and a review procedure matters during reviews. Writing either into a Claude Code output style would be too broad, because a style's instructions reach each response for the whole session. These instructions should load only when the work calls for them or when the user asks for them directly, so other answers aren't shaped by them. In Claude Code, that behavior comes from a skill.